The connection to megascenes.com in the Video Editor AI plugin comes from one of its included components. That plugin, found in the Claude marketplace, trims and edits videos from a person's MegaScenes library. Under "What's included", its listing gives the connecting component the name "Video Editor AI Megascenes", followed by the words "Connects to megascenes.com".